**A client wants me to promise throughput equal to our Claude API rate limit. Safe to put in writing?**

Don't base the promise on that number. Claude API limits describe the maximum usage your organization is allowed, and they are not guaranteed minimums. A rate limit tells you where the API will stop you, not how much capacity is assured for you. The limits exist for other purposes: preventing API abuse, reducing unintentional overspend and distributing resources fairly among users. They are also designed to keep the impact on common customer usage patterns small. Present the figure to your client as an upper bound.